**Q: How destructive is a memory delete supposed to be? I'm nervous about one call wiping everything my agent has stored.**

The `delete` command of the Claude API memory tool (`memory_20250818`) removes a file or, if the path is a directory, that directory and all of its contents recursively:

```json
{
  "command": "delete",
  "path": "/memories/old_drafts"
}
```

Your client-side handler should protect the root. The tool description tells Claude that it cannot delete the `/memories` directory itself, so reject any `delete` whose path is the memory root. Because your application runs the operation, that check belongs in your code.

The recommended returns are `"Successfully deleted {path}"` on success and `"Error: The path {path} does not exist"` when no such file or directory is found.